Pausing a turn before the platform ends it is the goal for long work on Claude Models on Google Cloud (Anthropic managed). There, a request still running after 30 minutes can end with nothing to resume from, since no resumption token comes back. With the Resumable Messages beta enabled, a request that hits its server timeout instead returns a 200 response with `stop_reason: "server_timeout"`, which can be resumed if it has a token. To make that stop arrive first, give `server_timeout_minutes` a value in the 15 to 29 range.

```json
"server_timeout_minutes": 20
```